Priya prepared for a client review in the morning. After lunch she runs the preparation again with fresh holdings and chooses to save them as new. She worries that the second run will wipe out the morning's record, since both carry the same household and today's date.

The `/pre-meeting` skill of Anthropic's Claude for Financial Advisors plugin keeps both. It saves a new portfolio in the portfolio analytics platform (for example BlackRock Advisor Center) under `"{Household Name} — Pre-Meeting {YYYY-MM-DD}"`. According to the skill, names there must be unique among the advisor's saved portfolios and saved households, compared trimmed and case-sensitively. Two runs on one day would produce the same name, so the skill tells Claude to give the second one a short distinguishing suffix rather than overwrite the first.